**Q: On my MCP server, can I fetch a receiver's well-known file with a plain HTTP client, cache it forever and mark the origin as verified for everyone?**

None of those three shortcuts fits the MCP Events extension (SEP-3415, 2026-10-05). The file `/.well-known/mcp-webhook-receiver.json` lists the path prefixes on an `https` origin that accept webhook deliveries, and it replaces the challenge POST.

The server fetches it over the same SSRF-hardened path that it uses for deliveries, the one that guards against requests to internal addresses. It MAY cache the document per origin, but only for a bounded period and respecting HTTP caching headers. The verification that the document establishes is still recorded per `(principal, url)`, the pair of authorized caller and callback URL, as with the handshake, allowlist and out-of-band paths.